A shared helper that adds sampling controls to every Claude API call will produce 400 errors once it points at Claude Fable 5, 5.1 or 5.2, Claude Opus 4.7, 4.8, 5, 5.5 or 5.6, or Claude Sonnet 5.6. These models reject three fields: `temperature`, `top_p` and `top_k`. Removing whichever of them the helper sends resolves that error. This request carries none of them:

```json
{
  "model": "claude-opus-5-6",
  "max_tokens": 1024,
  "messages": [{"role": "user", "content": "Name three rivers in Spain."}]
}
```